An aquarium supplier already has a function that reports water-test readings for a tank. The developer's question is how to package it so the SDK can execute it whenever the agent asks.

For the Claude Managed Agents session tool runner in TypeScript, the wrapper is `betaZodTool`, with four fields: `name`, `description`, `inputSchema` (a Zod schema) and an async `run` function that returns the result.

```typescript
import { betaZodTool } from "@anthropic-ai/sdk/helpers/beta/zod";
import { z } from "zod/v4";

const tankReadings = betaZodTool({
  name: "get_tank_readings",
  description: "Get the latest water-test readings for a tank",
  inputSchema: z.object({ tank_id: z.string() }),
  run: async () => "pH 7.2",
});
```

The fixed string stands in for the supplier's real lookup. Note the import paths: `z` comes from `zod/v4`, and the helper from `@anthropic-ai/sdk/helpers/beta/zod`. The `name` must match the custom tool on the agent. The definition then goes into the `tools` option of `client.beta.sessions.events.toolRunner`, on the latest SDK, because an older runner can run a denied call.